**The server certificate update after restoring `data/`**

The server certificate update follows a backup restore of `data/` on a Claude Enterprise MCP tunnel running on Docker Compose, since the restored certificate can be expired. Use the first case that matches. With your own server certificate, copy in the current one. On an added host, copy the certificate from the first host. On the first host, run the renewal command from the deployment directory:

```bash
docker compose run --rm -T setup renew-cert --output=dir:/data --renew-before=720h
```